A platform engineer, Viktor, runs agents on short-lived workers. He wants conversations kept in storage that his team manages, and he has been sketching a cron job to copy session data off each machine.

Before building that, he should look at session storage in the Claude Agent SDK. The option `sessionStore` in TypeScript, or `session_store` in Python, configures external session persistence. Viktor sets it in the options object his service passes when it starts a session: `Options` for TypeScript, `ClaudeAgentOptions` for Python.

He should keep it distinct from the other session options. `resume` continues a stored session, and `forkSession` / `fork_session` branches one. Those two say what to do with a session, while `sessionStore` / `session_store` is the one concerned with persisting sessions externally.